**Claude Haiku 5.5 and fallback**

Claude Haiku 5.5 has no permitted fallback models, no server-side fallback and no fallback credit. The `fallbacks` field, which normally lets another model take over a refused request, behaves in two ways on this model. With `fallbacks: "default"`, a request that Claude Haiku 5.5 declines remains declined. With a list of models, the Claude API returns a 400 error. A developer can still retry on another model, and that retry pays the full price of writing the fallback model's cache.